Volunteers at a music festival asked for Claude to stay silent in their shift-swap Slack channel. The festival's developer turned it off and now considers deleting the channel's Claude data to tidy up.

Removal could undo that silence, because a channel removed from Claude Tag inherits whether Claude is on, such as from its Slack workspace. The Claude Tag API (beta, Claude Enterprise organizations only) offers a check. Call List Slack Workspaces with `include_inherited` set to `true`; the name is `includeInherited` in Java and PHP and `IncludeInherited` in C# and Go. Find the channel's workspace. If its `enabled` setting (`Enabled` in C# and Go) is `true`, removal would turn Claude back on, so keep the channel.

For a channel shared across an Enterprise Grid, this check isn't enough. When Claude must stay off there, keep the channel and limit Claude in it.